**The 5,000-character prompt limit and Debug log level in VS Code**

Seeing Claude Code's debug lines in the VS Code output log once start-up has finished requires the log level to be Debug, following release 2.1.333. That release also set a ceiling of 5,000 characters on prompts passed through a link: anything longer is refused. The links subject to this limit are `vscode://anthropic.claude-code/open` links.